# Design note: narrowing Claude Desktop extensions with device keys

Desktop extensions are local MCP servers, packaged as `.mcpb` files, that people install in Claude Desktop. An IT administrator can restrict them per computer with device keys. These are settings that a device management tool installs, either in a macOS configuration profile or under `HKEY_LOCAL_MACHINE` in the Windows registry. A key applies no matter which account signs in, and one that turns off extensions or the directory takes priority over organization settings.

One key, `isDesktopExtensionEnabled`, turns extensions off entirely when it is `false`. Three others restrict a single route, and each leaves something open.

- **`isDesktopExtensionDirectoryEnabled` set to `false`** closes the directory. Members can't install from it, not even extensions the organization uploaded, and extensions previously installed from it receive no more updates. While the organization's allowlist of permitted extensions is off, members can still install an `.mcpb` file they have.
- **`isDesktopExtensionSignatureRequired` set to `true`** rejects unsigned extensions at install time with the message "This extension isn't signed. Ask your administrator to allow it or install a signed version." Unsigned extensions already on the computer go on working.
- **`developerModeEnabled` set to `false`** removes the app's developer tools and the option to install an unpacked extension. Unpacked extensions installed earlier continue to run.

The signature and developer mode keys therefore stop new installs without disabling what members already have.

The baseline matters too. On a computer that signs in to claude.ai with none of these four keys set, organization settings determine what members can install, and unsigned extensions are permitted.